`ANTHROPIC_FEDERATION_RULE_ID`, `ANTHROPIC_ORGANIZATION_ID` and `ANTHROPIC_IDENTITY_TOKEN` must be exported before re-running the setup component to rotate a tunnel token. This applies to Docker Compose deployments of Claude Platform MCP tunnels (research preview) with programmatic access through Workload Identity Federation. Two further variables are conditional, as the comments show:

```bash
# export TUNNEL_ID=tnl_...   # set only if you set it during install
export ANTHROPIC_FEDERATION_RULE_ID=fdrl_...
export ANTHROPIC_ORGANIZATION_ID=00000000-0000-0000-0000-000000000000
# export ANTHROPIC_WORKSPACE_ID=wrkspc_...   # if your rule is workspace-scoped
export ANTHROPIC_IDENTITY_TOKEN=...
```